**Delivery of Claude gift subscriptions**

A Claude gift subscription lets one person pay for a Claude plan that another person redeems. Purchasing is switched off at present: gift subscriptions are unavailable to buy, and Anthropic does not yet have a date to share for their return. The delivery methods described here therefore apply only to gifts purchased while they were still available.

Those gifts came with two delivery options, email delivery and a shareable link. The difference between them lies in who received the gift first.

*Email delivery* sent the gift to the recipient. It arrived directly in the recipient's inbox, and the email carried two things: the personalized message written by the giver, and a redemption button.

*The shareable link* went to the purchaser. Having received the link, the purchaser could pass it on in whatever way they liked, for example by putting it in a card, sending it in a text message, or handing it over in person.

This distinction tells people where to look for an older gift. Someone whose gift was sent by email delivery should search their own inbox for the message with the redemption button. Someone whose giver chose the shareable link should look for the card or text message that held it, or ask the giver, since the link was issued to the person who made the purchase.